In a conversation that mixes quick follow-ups with hard questions, not every turn needs the same depth. If thinking dominates Claude's output, the Claude API lets effort be lowered per message, so that only some turns are reduced. Going further and turning thinking off entirely gives up the most. Capability is the direct cost in both cases, and a look at the typical wait isn't enough, because the slow tail has to be checked as well.